A hobbyist with a drawer of spare boards wants a small gadget that shows what Claude is doing on her laptop, and she wonders whether she has to adopt Anthropic's example firmware to build it. She does not. The Hardware Buddy BLE Protocol, documented in REFERENCE.md of the anthropics/claude-desktop-buddy GitHub repository, is the wire protocol that the Claude desktop apps speak over Bluetooth LE (BLE), and implementing it needs no code from that repository. A device must do two things: advertise the Nordic UART Service, which is the de-facto standard for serial data over BLE, and parse JSON that arrives one object per line. An Arduino, an ESP32, an nRF52 or a Raspberry Pi with a BLE dongle will work, so she can pick any of those from the drawer.